Setups, operations, toolpaths and machining time for a part come, in Claude for Manufacturing, from the CAM path of `quote-build`. That path does not start from an arbitrary model: its input is the one built by `rfq-to-quote` and confirmed by the estimator. It is one of three users of the plugin's interface to CAD. The design step of `rfq-to-quote` (step 7) and `design-space-explore` are the other two, and all three rely on `cad-adapter.md`.